**Worked example: tracing an edit with Definely's tools**

Suppose a lawyer plans to rewrite one section of an agreement and wants to know what else the change touches. Definely, a contract review plugin in the Claude marketplace, addresses this kind of question. Its listing says that Definely's MCP (Model Context Protocol) server can resolve definitions, validate cross-references, map dependencies and run structural diffs to show how edits propagate across an agreement. The steps below pair the lawyer's questions with tool names from the plugin as an illustration.

**Orient in the document.** The name `get_document_table_of_contents` fits a first look at the agreement's layout. To place a passage within that layout, the plugin lists `get_containing_section`, and to see what a section holds it lists `get_items_in_this_section`.

**Read the wording.** Two tools are named for retrieving text, `fetch_text_by_item_name` and `get_text_of_this_item`.

**Follow the links both ways.** Other parts of the agreement may point to the section being rewritten, which is the question that `find_where_this_section_is_referenced` is named for. The section may also point elsewhere, which matches `find_cross_references_in_this_section`.

This exercise reflects the uses that Definely's listing gives for the server. The listing presents it as a way to catch broken links and inconsistencies, to explain impacts clearly, and to base legal reasoning on "contract topology, not just text."